**When `session.usage` is emitted**

`session.usage`, the Claude Managed Agents (beta) event that snapshots cumulative usage and cost at public list rates, is emitted immediately before a session goes idle. This happens whatever the stop reason is. A session that reaches its budget, the hard spend ceiling set at creation, therefore always emits one right before its `session.status_idle` event with a `stop_reason` of `budget_reached`. A client watching the stream has the session's `list_cost` in hand when that idle event arrives.